Some Claude models refuse `thinking` of type `enabled` on the native Claude API. When an OpenAI SDK request to one of them carries `{"type": "enabled", "budget_tokens": N}` through Anthropic's compatibility layer, the layer turns it into adaptive thinking. The budget value changes nothing on those models, yet `budget_tokens` must still be present. Asking for the adaptive mode directly fails: the layer responds with a 400 error when `thinking` is `{"type": "adaptive"}`.